**Q: I edited `.mcp.json` while Claude Code was running and expected it to pick up the new server on save. Nothing happened. Doesn't it reload?**

Saving isn't enough. Claude Code reads `.mcp.json`, the project-scope MCP configuration file in the project root, when a session starts. After editing it, exit the session and start it again.

If a server is still missing after the restart, its entry may be malformed. Claude Code skips a malformed entry and still loads the other servers in the file. Run this from your shell and look for a parse warning:

```bash
claude mcp list
```

The warning names the offending field. Correct that field, save the file, and restart the session once more so that the fix is read.